# How to read an MCP resource from a Python client

In the Model Context Protocol (MCP), a resource is server data identified by a URI. These steps add a `read_resource` method to a Python MCP client so that it can fetch one.

**1. Add the imports.** The `json` module parses JSON responses, and `AnyUrl` from `pydantic` gives the URI parameter proper type handling.

```python
import json
from pydantic import AnyUrl
```

**2. Send the request.** Write an async method on the client that accepts a URI string identifying the resource to fetch. Wrap the string in `AnyUrl` and await the session's own `read_resource` call.

```python
async def read_resource(self, uri: str) -> Any:
    result = await self.session().read_resource(AnyUrl(uri))
    resource = result.contents[0]
```

**3. Take the first item.** The server's response carries a list named `contents`. In the typical case only the element at index 0 is needed. It holds the resource data itself together with metadata, including the MIME type, a label such as `application/json` that describes the format of the content.

**4. Parse according to that label.** Different resources return different types of content, so the client reads `resource.mimeType` as its hint for choosing a parsing strategy. Continue the method body like this:

```python
    if isinstance(resource, types.TextResourceContents):
        if resource.mimeType == "application/json":
            return json.loads(resource.text)

        return resource.text
```

Callers of the finished method receive a Python object for a JSON resource and a string for a plain text resource.